**Activity events load, but chat contents return `permission_error`**

*Same key, two results. `GET /v1/compliance/activities` succeeds, and requests for claude.ai chats fail. Why?*

The two kinds of data in Anthropic's Compliance API have different requirements. The Activity Feed, which returns organization-wide activity events, accepts any key that has `read:compliance_activities`. For claude.ai chats, files, projects, and session transcripts, use a Compliance Access Key with `read:compliance_user_data`. A key that holds only the activity scope gets a 403 like this:

```json
{
  "error": {
    "type": "permission_error",
    "message": "Missing required scopes. Got: ['read:compliance_activities'] Needed one of: ['read:compliance_user_data', 'read:org_audit']"
  }
}
```

If your key starts with `sk-ant-admin01-`, it is a Console Admin API key, which has no selectable scopes and can't carry the scopes for chats, files, or projects. Compliance Access Keys are created in claude.ai.